**Q: A teammate says we should spin up a fresh workspace before turning on our Azure-held key for Claude. Why not reuse the one we have?**

Your teammate has a point. On Claude Platform, customer-managed encryption keys (CMEK) with Azure Key Vault need a workspace that retains data, and a new workspace is the ideal choice. The reason is that existing data stays under Anthropic's key, so whatever your current workspace already holds would not move under your Azure key.

If your organization is on Claude Enterprise, the preparation is different: some features turn off or change under CMEK, and you should know which ones before you start the setup.